`limits.stream_idle_timeout` is a streaming limit in self-hosted Claude Managed Agents with a default of 5 minutes. When buffering in a model gateway holds a streamed reply past this limit, the server retries until the turn fails. Each of those attempts might be billed. To fix the problem, turn off buffering in the gateway or, if that isn't possible, turn off streaming.